**How to target a second workspace from one process on Claude Models on Google Cloud (Anthropic managed)**

A deployment often sets `ANTHROPIC_GOOGLE_CLOUD_WORKSPACE_ID` once for the whole process, while one job needs a different workspace. The beta SDK clients for this platform, the Anthropic-operated Claude API behind a Google Cloud project, allow that without touching the environment.

**Step 1: get the other workspace's ID.** Open the Claude Console and go to Settings > Workspaces. The ID begins with `wrkspc_`. Anyone lacking Console access needs a colleague with access to look it up.

**Step 2: hand it to the constructor.** Explicit values override environment variables. In Python:

```python
from anthropic import AnthropicGoogleCloud

default_client = AnthropicGoogleCloud()
reports_client = AnthropicGoogleCloud(workspace_id="wrkspc_...")
```

The names for project and workspace vary by language:

| Language | Project | Workspace | Where |
|---|---|---|---|
| Python, Ruby | `project` | `workspace_id` | constructor |
| TypeScript, PHP | `project` | `workspaceId` | constructor |
| Go | `Project` | `WorkspaceID` | constructor |
| Java | `.project()` | `.workspaceId()` | `GoogleCloudBackend.builder().fromEnv()` |
| C# | `Project` | `WorkspaceId` | `GoogleCloudClientOptions` |
| Rust | `.project()` | `.workspace_id()` | `google_cloud::ClientBuilder::from_env()` |

Go ends the workspace name with `ID` while C# ends it with `Id`.

**Step 3: leave the URL alone.** Do not compose a second endpoint string for the new workspace. The client derives its endpoint from the project, workspace and location it was given, so changing the workspace value is enough.